With seven months of sales leads recorded, a startup founder wants to put one precise number for next year on an investor slide.

The forecasting caveats in the performance-report skill, part of Anthropic's marketing plugin (`/performance-report`), weigh against that plan on several counts. Short-term forecasts of 1-3 months are more reliable than long-term ones, and the founder is looking a full year ahead. Forecasts based on fewer than 12 data points should be flagged as low confidence, which applies to seven monthly figures. External factors such as market shifts, competitive moves and economic changes can invalidate trend-based forecasts. Finally, forecasts should always be presented as ranges and not as exact numbers.

Following these caveats, the slide would carry a range in place of the single figure, together with a low-confidence flag.